**Q: My vulnerability scan with the Claude Security plugin for Claude Code died before it wrote a report, and I closed the session in frustration. I assume I have to start over from zero?**

Usually you don't. A scan in your session that stops before writing its report can be continued. Leave your checkout unchanged, and leave the scan's `CLAUDE-SECURITY-<timestamp>/` results directory unchanged too. Because you closed the session, resume it first: the request has to be made in the same session that ran the scan. Then enter:

```text
/claude-security continue the scan
```

There is one exception. If the session says that safeguards stopped one of the scan's agents, that scan can't be continued, and you need to start a new scan instead.